`AskUserQuestion` gathers decisions from a user by presenting questions with concrete options, and a single call can hold more than one decision. The claude-api skill's `latency-optimize` workflow uses it in place of free-text prose for choices such as the cost limit or which result to apply, with two to four options per question. The agent writes its findings in the reply first and then makes the call. Headless runs may lack the tool; there the agent asks one short question at a time.